Turning an async Python function into an MCP tool for Claude requires a unique identifier, a human-readable description, and a schema for the inputs. Behavioral hints for clients, in a `ToolAnnotations` object, can be added as a fourth item. The Python Agent SDK takes these as `name`, `description`, `input_schema`, and `annotations` on its type-safe `tool()` decorator, and the decorated function becomes an `SdkMcpTool`.

```python
from typing import Any
from claude_agent_sdk import tool


@tool("greet", "Greet a user", {"name": str})
async def greet(args: dict[str, Any]) -> dict[str, Any]:
    return {"content": [{"type": "text", "text": f"Hello, {args['name']}!"}]}
```